**Why did EventBridge fire twice for one Safety Case?**

*Our Amazon EventBridge rule watches `review-cases/` in the Enterprise Frontier Safeguards Case bucket. It paged us for a new case, then paged again later for the same file. Is our rule broken?*

A repeat match is expected. In Enterprise Frontier Safeguards (beta), Anthropic can overwrite a Safety Case file, for example when the case closes, and your rule can match that later write as well. An event doesn't tell you that a case is new, so have the handler open the file and read `status`. An open case contains:

```json
"status": { "type": "open" }
```

The other value of `status.type` is `closed`. Checking that field lets your alerting tell a case that awaits investigation from one that has ended.